The `ml_dsa_65` signature should be mandatory in a custom verifier of the Access Transparency transparency log (beta) if that verifier supports ML-DSA-65. It is required in addition to the ECDSA signature on a checkpoint, the log's signed commitment to its entries. One exception is tied to a date: before February 12, 2027, accept a checkpoint that lacks it. The ML-DSA-65 key itself begins signing a week earlier, on February 5, 2027.